**Raw audio format of the Zoom Meeting SDK on Linux**

The raw audio format of the Zoom Meeting SDK on Linux is described by four properties in the Meeting SDK Linux reference of the Zoom plugin for Claude. The format is raw PCM. The sample rate is 32000 Hz, and the bit depth is 16-bit. For channels, the reference lists two options, mono or stereo.